**The `type` field of MCP content objects**

`type` appears on every content object in a Model Context Protocol (MCP) tool result and says what kind of content the object holds. In protocol version 2026-07-28 the values are `text` for text content, `image` for images, `audio` for audio, `resource_link` for resource links and `resource` for embedded resources. Not every model accepts all of these types. An MCP client may therefore need to handle content that its model does not support.